**One webview per rendering context in Zoom Layers**

A Zoom app using the Layers API cannot put several webviews into one rendering context, because there is no multi-webview support and a single webview is the maximum. Nor can it point that webview at an arbitrary page: what appears is the app itself, rendered off-screen from the home URL set up in `zoomSdk.config()`. Both limits are stated in the Layers API reference of the partner-built Zoom plugin (Anthropic's knowledge-work-plugins repository) for the Zoom Apps SDK's `drawWebView()` method.